**Which upgrade route to Claude Enterprise applies?**

Whether an organization is working with an Anthropic account executive decides how it moves from a Claude Team plan to Enterprise. If an account executive is arranging an invoiced or contracted agreement, the migration goes through the Anthropic sales team, and this route is called the sales-assisted flow. The second of the two available routes is the self-serve flow. Each comes with its own procedure and schedule, so steps from one shouldn't be assumed to fit the other.